While working through the Claude Academy course on Claude with Amazon Bedrock, a student named Farah has written Python functions that read and change files. She asks Claude to look at a file, yet her chat function, the helper that sends messages to the model, passes along nothing that tells Claude file editing is available.

The missing step is enabling the Text Editor Tool, Claude's built-in tool for viewing, editing and creating files. In that course, setup means modifying the chat function so that it accepts the text editor version as a parameter and includes it in the model configuration. The value depends on the model:

```python
# For Claude 4 and later models
text_editor = "text_editor_20250728"

# For earlier Claude models
text_editor = "text_editor_20250124"
```

Farah keeps her file functions, since Claude supplies only the tool's JSON schema and her code performs the operations.